**No page numbers in MCP list results**

Someone looking for a way to request "page 3" of a Model Context Protocol (MCP) list will not find numbered pages in the 2026-07-28 specification. A place in the result set is marked by a string token that the server supplies and that the client treats as opaque, without reading meaning into it. That token is the cursor, and the model is known as opaque cursor-based pagination.